Eleven firms made up Anthropic's initial list of SMB-focused consulting partners and system integrators: A.team, AnswerRocket, Bold Tech, Caylent, First Line Software, Grid Dynamics, LightCI, Loka, Praecipio, Rosetree Solutions, and The Agile Monkeys. The list was described as a beginning, with further additions planned. Anthropic published it with the fall update to Claude for Small Business, and the firms were identified from among the members of the Claude Partner Network.